**What can I read about Claude Tag from Terraform without managing it?**

The Anthropic Terraform provider offers eight Claude Tag data sources, in singular and plural pairs:

- `anthropic_beta_claude_tag_slack_channel` reads one channel, and `anthropic_beta_claude_tag_slack_channels` lists the channels set up in a workspace.
- `anthropic_beta_claude_tag_slack_workspace` reads one workspace, and `anthropic_beta_claude_tag_slack_workspaces` lists your workspaces that are set up.
- `anthropic_beta_claude_tag_bundle` reads one Bundle, and `anthropic_beta_claude_tag_bundles` lists your organization's Bundles.
- `anthropic_beta_claude_tag_bundle_target` reads one Bundle target (a Bundle's attachment to a channel or workspace), and `anthropic_beta_claude_tag_bundle_targets` lists a Bundle's targets.

They all use the Claude Tag API, which is in beta and available to Claude Enterprise organizations only.